# Worked example: critical-path removals in the VS Code chat panel

Priya uses the Claude Code VS Code extension's chat panel inside an isolated container. Claude tries a deletion that Claude Code classes as a critical-path removal, the category that includes `rm -rf` on the working directory itself. She expects a prompt and gets a denial.

She is in `auto` mode on v2.1.281 or later, and the classifier model did not decide this command. `auto` mode would ask her in the terminal with a time limit, but that prompt doesn't exist in the chat panel, so the default is to deny. The Desktop app, `-p` runs and Agent SDK sessions behave the same way, as do in-process teammates and subagents started in the background.

Switching to `bypassPermissions` doesn't help. In that mode the terminal asks for approval, while the chat panel and the Desktop app deny the removal unless a `PermissionRequest` hook allows it.

For this one deletion, Priya reads the full command and runs it in her shell, an option available wherever a removal is denied.

To change future outcomes, she edits VS Code's own user `settings.json`, since `CLAUDE_CODE_DISABLE_DANGEROUS_RM_TIMEOUT` does not go in a Claude Code settings file:

```json
{
  "claudeCode.environmentVariables": [
    { "name": "CLAUDE_CODE_DISABLE_DANGEROUS_RM_TIMEOUT", "value": "1" }
  ]
}
```

She then opens a new conversation. From there, the chat panel asks her in `bypassPermissions` mode, and in `auto` mode the classifier makes the decision.